`IZoomVideoSDKAudioSender`, `IZoomVideoSDKVideoSender` and `IZoomVideoSDKShareSender` are the raw data senders of the Zoom Video SDK for Linux, for audio, video and share respectively. The Senders group in the Linux API reference of the Zoom plugin for Claude holds five classes in total. The remaining two concern share audio: `IZoomVideoSDKShareAudioSender` is the share audio sender, and `IZoomVideoSDKShareAudioSource` is the share audio source.